**Q: I vaguely recall Haiku beating Sonnet in the Promptfoo comparison from Anthropic's RAG cookbook. Do I have that right?**

It was the other way around. In the recorded Promptfoo end-to-end run from the July 2024 Claude Cookbook guide "Retrieval augmented generation", Claude 3.5 Sonnet was the best performing provider with an average score of 85.00%. Claude 3 Haiku was the worst with 78.00%. The notebook printed:

```
Overall Statistics:
Best Performing Provider: 3.5 Sonnet: T-0.0 (85.00%)
Worst Performing Provider: Haiku: T-0.0 (78.00%)
```

Those two models were the ones compared, and they finished 7 percentage points apart. The scores describe that recorded run. Re-running the eval with Promptfoo, an open source LLM evaluation toolkit, replaces them with results for the models in `promptfooconfig_end_to_end.yaml`.